**How the commerce-agents merchant agent runs on Managed Agents**

Anthropic's GitHub repository anthropics/commerce-agents includes a merchant agent, an assistant that a business's staff use to run the back office. The directory `merchant-agent/managed-agents` runs it as an Anthropic-hosted agent on the Managed Agents API, which is in beta. On this path the platform runs the agent loop and holds the session. The skills, the prompt and the tool contracts still come from the repository.

A manifest file, `merchant-agent/agent.yaml`, defines the hosted agent. It sets the model and the effort level, and it declares 5 skills, 18 merchant tools and 4 presentation tools. The system prompt sits beside it in `merchant-agent/system.md`. That file is derived from `merchant_agent.prompt.build_static_system`, and its header lists where it differs from that origin.

The business's back-office systems do not move to the platform. They stay behind an MCP server that the business hosts, and the hosted agent calls that server over HTTPS with a credential drawn from a vault. Every change is staged by the server first, meaning it is recorded as a proposal. The server applies a change only once the platform's approval prompt has been answered. What the agent can see of the business is limited to what the server returns on each call.

Among the platform's built-in agent tools, the manifest enables just one, `read`, because the platform uses it to load skill bodies. The `run_analysis` tool is absent from the Managed Agents path. The manifest does not declare it, and `system.md` contains no analysis rule.